**`@` include lines in `REVIEW.md` (Claude Code's Code Review)**

An `@` include line pulls another file into the root `REVIEW.md`, the file that holds review-only instructions for Code Review in Claude Code. The line contains only `@` and a file name. When Code Review reads `REVIEW.md` from a protected branch, it puts the named file's contents in place of the line, and they apply as part of `REVIEW.md`. Includes suit a `REVIEW.md` that has grown long, or review rules already kept in another file.

```markdown
# Review instructions

Report at most five Nits per review.

@review-security.md
@review-api.md
```